Accepting the terms is a job for an Organization Admin, and it happens only after Anthropic has confirmed eligibility. The place to do it is the Claude Console's Programs page at https://platform.claude.com/settings/programs. An organization that sees no listing there has to submit an application beforehand. Once the terms are accepted, the platform-specific setup guide comes last. This sequence gives an organization Enterprise Frontier Safeguards (EFS), the beta Zero Data Retention offering for Claude's most capable models, for its own use.